A Messages call from Java can succeed even though the Claude API response holds a value of an unexpected type. The Anthropic Java SDK behaves this way by default: a type mismatch doesn't cause a throw when the response arrives. Code that never touches the affected property sees no error from it. Code that directly reads that property triggers the failure at that moment, in the form of `AnthropicInvalidDataException`.